A 307 redirect issued after a person submits your connector's permission form would pass that form's contents on to the OAuth client, which is why only 302 or 303 should follow it. The rule covers the last redirect in connector sign-up with Claude (beta), which goes to the `redirect_uri` in Claude's saved authorization request and carries two things: the authorization code from your server and the `state` that Claude sent. It's allowed only while the saved request is under 30 minutes old. This redirect is what completes Claude's request.